**Q: I've run gateways for years. Our load balancer bounces `http` to `https`, which every sane client follows. Why would Claude Code's model discovery care?**

Claude Code deliberately refuses to follow it. During gateway model discovery, the opt-in startup call to `/v1/models` that fills the `/model` picker, any redirect counts as a failure. The request carries a credential, and rejecting redirects keeps that credential from leaking to whatever the redirect points at. There is no exception for an `http` to `https` upgrade: discovery fails in that case as well, and it fails silently, so developers see no error. Make `/v1/models` answer directly at the base URL configured in `ANTHROPIC_BASE_URL`, with no hop in between.